Finding the experience behind a firm's next matter can start with a plain-language question in Claude about the firm's clients, matters, people, packets, or content. The answer comes back as a table for the user to review. The feature that does this is Firm AI Search, which runs on Litera Foundation within the Litera connector for Claude and is available only to firms that have the matching Litera Foundation product.